**I learn best by running things. Does Anthropic have hands-on examples for stuff like working with PDFs, or is it all reading?**

There are runnable examples in the Claude Cookbook. According to the recorded evaluation in the Cookbook's retrieval augmented generation (RAG) guide, published July 2, 2024, the Cookbook provides interactive Jupyter notebooks that demonstrate functionality such as PDF handling and embeddings. The RAG guide is itself part of the Cookbook: it walks through a basic RAG system with Voyage AI embeddings, an evaluation suite, summary indexing and re-ranking with Claude. To follow it you need API keys from both Anthropic and Voyage AI.